Learning by editing and reviewing is the approach taken when Claude fills in what can be filled of a clinic memo, that is, the scaffold and a framework rule statement, and marks items for the student to check. Even then the student writes the application and the conclusion, because `[STUDENT ANALYSIS]` and `[STUDENT CONCLUSION]` stay empty by design. In the `memo` skill of Anthropic's Claude for Law School Clinics (legal-clinic) plugin, this teaching mode is called the `assist` posture.